A tabletop role-playing publisher wants each campaign book drafted as one very long response, queued from Java with no one waiting on it. The developer knows the name of the beta that lifts the output limit and wonders where it plugs in.

That beta, `output-300k-2026-03-24`, raises the `max_tokens` cap to 300,000 for Claude Message Batches (asynchronous groups of Messages API requests) on supported models, which exclude Claude Opus 5.6 and Claude Sonnet 5.6. Being a beta, it needs the Java SDK's beta client path, the beta package's `BatchCreateParams`, and the name on the outer builder. Here `supportedModel` holds the ID of a model that supports it:

```java
import com.anthropic.models.beta.messages.batches.BatchCreateParams;

client.beta().messages().batches().create(BatchCreateParams.builder()
    .addBeta("output-300k-2026-03-24")
    .addRequest(BatchCreateParams.Request.builder()
        .customId("campaign-1")
        .params(BatchCreateParams.Request.Params.builder()
            .model(supportedModel)
            .maxTokens(300000L)
            .addUserMessage("Draft the full desert campaign book")
            .build())
        .build())
    .build());
```